Some tool calls stay in a Claude API prompt no matter how much tool result clearing happens around them. These are async tool calls that the application answered with `status: "running"`. The call and all its results are exempt, and the exemption continues after the call finishes. Such calls are also skipped when counting toward `keep` or toward a `trigger` in `tool_uses`. This rule belongs to the beta context editing strategy `clear_tool_uses_20250919`.